**`write:claude_tag` on its own**

`write:claude_tag`, when it is the only scope on an Enterprise Admin API key, permits `POST` and `DELETE` calls to the Claude Tag API and leaves out reads. `GET` endpoints belong to the separate `read:claude_tag` scope. One thing stays visible to a write-only key: the response to a change contains the resource that was changed. The Claude Tag API is in beta and limited to Claude Enterprise organizations.